**Q: I assumed I'd have to write up a full inventory of our nonprofit's systems before Claude could learn where things are. Is that how it goes?**

That isn't how it plays out in the Claude Academy tutorial "Claude for nonprofits in action: getting started." There, an operations lead simply asks Claude to learn where her organization keeps everything, and Claude responds by asking her a few quick rounds of questions. The information comes out through that back-and-forth. Her part is to answer the questions and to connect the one tool that Claude can't reach yet. Claude then saves a map of where everything is kept to memory.